A product director oversees two devices, one high-risk and one moderate-risk. The moderate-risk one is unusual, and he is unsure whether anything comparable has been cleared. He asks which route each should be researched under.

The pathway decision, Step 2A.2 of the Clinical Trial Protocol skill, answers by device class. The skill is a Claude Code skill in Anthropic's anthropics/healthcare repository.

A Class III (high-risk) device goes to the PMA Research Track, Step 2A.3a, which studies premarket approvals. A Class II (moderate-risk) device goes to the 510(k) Research Track, Step 2A.3b, which searches for predicate devices. If no predicates are found, the skill says to consider the De Novo Track, Step 2A.3c, meant for novel devices.

His unusual device is therefore searched for predicates first, with De Novo considered only if none turn up.